A developer at a tutoring company wants his dashboard to react when something happens in a live Zoom lesson, and his logs show control messages numbered 6, 8 and 9 that he can't tell apart. The manual WebSocket example in the RTMS skill of the Zoom plugin (anthropics/knowledge-work-plugins) lists them for the Zoom RTMS signaling WebSocket, the control connection.

To subscribe to events, the client sends `msg_type` 5, EVENT_SUBSCRIPTION. The other three come from the server: 6 is EVENT_UPDATE, an event notification; 8 is STREAM_STATE_UPDATE, meaning the stream state changed; 9 is SESSION_STATE_UPDATE, meaning the session state changed. Since each means something different, the example branches on `msg.msg_type`:

```javascript
case 6:  // EVENT_UPDATE
  handleEventUpdate(msg, streamId);
  break;
case 8:  // STREAM_STATE_UPDATE
  console.log('Stream state:', msg.state);
  break;
case 9:  // SESSION_STATE_UPDATE
  console.log('Session state:', msg.state);
  break;
```